A DAO's part-time treasurer asks Claude Code how Ethereum is configured in TRES Finance, and the answer from the API contains no rows at all. She worries that the chain's setup has been wiped.

The tres-settings-management skill of the TRES Finance plugin treats this outcome as normal. In the TRES MCP GraphQL API, the `platformSettings` query returns only platforms and accounts that have explicit overrides, so a platform running entirely on defaults doesn't appear. For a query like this one:

```graphql
query {
  platformSettings(platform: ETHEREUM) {
    results { settingsId platform internalAccountId }
  }
}
```

empty results mean that there are no custom overrides and the platform uses defaults. The skill tells Claude to explain this to the user, so the treasurer hears that default settings apply to Ethereum.